**Briefing for a finance lead: Claude Opus 4.7 and the two AWS offerings**

Engineering has asked to adopt Claude Opus 4.7 and has mentioned two products with AWS in the description. This briefing separates the three topics.

**The model.** Claude Opus 4.7 launched on April 16, 2026, described then as Anthropic's most capable model for complex reasoning and agentic coding. The launch price was unchanged from Claude Opus 4.6, at $5 / $25 USD per MTok (million tokens). Two cautions belong in the forecast. The tokenizer was updated, so token counts should be measured again. The model also had API breaking changes versus Opus 4.6, so engineers need time with the migration guides before upgrading.

**Claude in Amazon Bedrock.** On the same date, this offering opened to all Amazon Bedrock customers. Claude Opus 4.7 and Claude Haiku 4.5 were self-serve from the Bedrock console. Calls used the Messages API endpoint at `/anthropic/v1/messages`, available in 27 AWS regions with both global and regional endpoints.

**Claude Platform on AWS.** This is a separate product, launched on May 11, 2026. It brought the Claude API to Anthropic-managed infrastructure reached through native AWS endpoints, with AWS billing and IAM authentication. Its launch scope was the full Messages API, Files API, Message Batches API, Claude Managed Agents, Agent Skills, code execution, and tool use.

**The question to put to engineering.** Ask which APIs the project calls. The Bedrock announcement described access through the Messages API endpoint, while the Claude Platform on AWS announcement also listed batches, files, and Managed Agents.